**Code intelligence plugins in Claude Code**

Code intelligence plugins for typed languages give Claude precise symbol navigation in Claude Code instead of text-based search. This reduces unnecessary file reads when exploring unfamiliar code: a single "go to definition" call replaces what might otherwise be a grep followed by reading multiple candidate files. Installed language servers also report type errors automatically after edits, so Claude catches mistakes without running a compiler.